**Questions from finance and operations about Claude Models on Google Cloud (Anthropic managed)**

Claude Models on Google Cloud (Anthropic managed) is the Claude API run by Anthropic, with Google Cloud handling access and billing.

*We have a spend commitment with Google Cloud. Does Claude usage draw it down?*
Yes. The usage counts toward the commitment just as other Google Cloud Marketplace purchases do.

*Which bill carries the charges?*
The Google Cloud bill does. Anthropic measures usage, expresses it in Claude Consumption Units of $0.01 USD each, and reports it to Google Cloud. There is no separate Anthropic invoice to reconcile.

*How do we see usage and cost detail?*
Open the **Usage** and **Cost** pages of the Claude Console, or pull the data programmatically with the Usage and Cost Analytics API, which is in beta.

*Our spend limit seems to trigger earlier than our discounted charges suggest. Why?*
Spend counts toward a limit at list prices, with discounts not yet subtracted. When that list-price total reaches a limit you set, requests come back with the spend limit error.

*Can we talk to a person about higher limits and skip the Console form?*
Any organization may contact its Anthropic account representative or sales. For some, that is the only route: an organization with HIPAA readiness enabled, a zero data retention (ZDR) arrangement, or customer-managed encryption keys (CMEK) turned on can't use the **Request higher limits** form. It sees **Contact sales** on the **Rate limits** page, or gets an error on submitting the form.